A finance director paid a consultant to build a budget-modeling skill and wants to know whether staff run it in spreadsheets or in slide decks. So far she has been polling her team by email.

The Claude API's Get Skill Usage endpoint, `GET /v1/organizations/analytics/skills`, answers this for organizations on a Claude Enterprise plan, using an API key with the `read:analytics` scope. Each row has an `office_metrics` object reporting Office Agent activity for a single skill on a given day, broken out into four Office products: `excel`, `outlook`, `powerpoint` and `word`.

```bash
curl "https://api.anthropic.com/v1/organizations/analytics/skills?date=2026-09-14" \
    -H 'anthropic-version: 2026-10-21' \
    -H "Authorization: Bearer $ANTHROPIC_API_KEY"
```

She finds her skill's row and compares `office_metrics.excel` with `office_metrics.powerpoint`. The date is UTC, and data typically arrives with a 1-day lag.